A sharper idea of what good agentic AI looks like is one thing that Zingage, the home care AI agent platform, gained from building on Claude, by its CEO's account. "Running Claude in production at scale every day has sharpened our own thinking about what good agentic AI looks like," Victor Hunt said. He added that the effect compounds over time, in ways he called hard to overstate.